If Remote Control (locally executed sessions synced across devices) becomes unavailable after you reduce what Claude Code sends, disabled feature-flag evaluation may be the cause. Two environment variables switch that evaluation off: `DISABLE_TELEMETRY`, which stops usage metrics when set to `1`, and `CLAUDE_CODE_DISABLE_NONESSENTIAL_TRAFFIC`, which stops all non-essential traffic together. Error reports, the other kind of operational telemetry, can be stopped alone while feature flags keep being evaluated:

```bash
export DISABLE_ERROR_REPORTING=1
```